The `quote-build` skill in Anthropic's Claude for Manufacturing plugin holds that a routing for a superseded revision "is not an estimate of anything." When such a routing turns up while labor hours are being worked out for a quote, it is shown as superseded and is never priced from. The top rung of the skill's hours ladder is reserved for a current-revision routing, which is cited.